To identify the state of a user's synced Claude Code memory or synced Claude Code settings on either side of a change, the Compliance API activity feed (`GET /v1/compliance/activities`) supplies a pair of checksums. One is the checksum from before the change, which is null if the store did not yet exist, and the other is the checksum after the change. The earlier value is in `previous_checksum` and the later one is in `new_checksum`. The pair is carried by the `claude_code_user_memory_updated` activity for memory and the `claude_code_user_settings_updated` activity for settings.